**Plugin `version` in `system/init` and `reload_plugins`**

The `plugins` entries of the `system/init` message and the `reload_plugins` response both gained a `version` field in version 0.3.214 of the Claude Agent SDK for TypeScript. The field holds the version given in each plugin's manifest. A host can therefore read plugin versions from the init message and again from the response to a plugin reload.